With 20 tasks in an eval, one task passing or failing shifts the pass rate by 5 percentage points. A gap narrower than that between two model configurations is usually not meaningful. This threshold is called the noise floor in the eval-audit-and-sweep skill from Anthropic's "Picking the Right Model" Code with Claude workshop, which says it must accompany the headline finding every time a sweep's recommendation is given.